The manager of a moving company hands Claude this week's hours. Tomás, who got a paycheck last week, appears nowhere. A name the manager hasn't set up as an employee, a friend of one of the drivers, has two days written in.

Both cases get flagged under the roster check in the payroll-prep skill, part of Anthropic's Small Business plugin. The check compares the active employee list to the last run. Someone paid last period and absent now is a flag because it means either a termination nobody recorded or a missing timesheet. Someone new with no hire record is also a flag, and the skill is firm here: "Never pay a person who is not on the roster." Claude raises Tomás's absence and the unrecorded name with the manager, and the driver's friend stays unpaid while he is off the roster.